An online furniture store lets Claude batch-resize product photos from the command line. For protection, the developer keeps a list of forbidden programs, refuses any command that begins with one, and adds a new entry each time a colleague finds a way around it.

With the Claude API's bash tool (`bash_20250124`), a blocklist is not sufficient. Each command is untrusted model output that the store's own code executes, and the handler needs these controls:

- Run commands in an isolated environment: a container, a VM or a restricted user.
- Apply an allowlist of permitted executables, here only the image utilities the job needs.
- Reject shell operators: `&&`, `|`, `;`, `` ` `` and `$()`.
- Set timeouts and resource limits.
- Log every command.

Rejecting operators matters because a command can start with a permitted program and chain a second program after it. Anthropic hosts no sandbox for this tool.